Claude Tag, in public beta as of August 2026, is the foundation for Anthropic's internal data analytics agent in Slack. Anyone at the company can ask the agent data-related questions and get answers backed by the same governed definitions that analysts use. Anthropic's data team reported that getting an agent to be accurate and getting it deployed where non-analysts can use it "turned out to be quite different motions."